A plugin in Claude is a single package that bundles the skills and connectors for one role. Skills are instructions for a workflow, and connectors link Claude to the tools a team works in. The plugin itself is a folder of plain-text instruction files, so you can open any of them and read exactly what a skill will do. Anthropic publishes pre-built plugins for roles like Sales, Finance, Legal, and Marketing, and each one comes with skills for that role's common workflows.